A sales operations developer wants to copy his company's entire CRM row, about forty columns plus a long notes field, onto each customer's record in the Claude API. He plans to store every column as a key-value label.

The place for such labels is the `metadata` body parameter of the Claude API's Update User Profile endpoint, `POST /v1/user_profiles/{user_profile_id}`, but forty columns will not fit. A user profile is the record of an entity that a platform serves through the API, and the `metadata` map has three limits:

- a maximum of 16 keys
- keys up to 64 characters
- string values up to 512 characters

He has to choose at most 16 columns and keep any note within 512 characters. Pairs are merged into the stored metadata, so a key that is no longer wanted is removed by setting its value to an empty string.